After reading an AI-generated summary of a long lease, a junior lawyer needs to confirm that each conclusion really appears in the document and that the laws cited exist. GC AI, a platform for in-house legal teams powered by Claude, treats verifiability as a central design principle. Its Exact Quote feature links conclusions directly to source text, so a lawyer can trace each finding to its origin. For the law itself, the platform uses integrated search to surface primary and secondary legal materials, producing complete citations to specific statutes, regulations, and official guidance. The junior lawyer would follow each Exact Quote link back to the lease wording and check the cited authorities before finalizing any advice.